# How to Generate and Check an Access Token for Zoom WebSockets

These steps follow the WebSockets preflight runbook in the Zoom plugin, a partner-built Claude plugin in the anthropics/knowledge-work-plugins GitHub repository. OAuth token generation is the first thing the runbook checks.

**Step 1: Gather the credentials.** The runbook says to use S2S (server-to-server) credentials together with the account ID. Its command reads them from `ZOOM_CLIENT_ID`, `ZOOM_CLIENT_SECRET`, and `ZOOM_ACCOUNT_ID`.

**Step 2: Request a token.** The token endpoint is `https://zoom.us/oauth/token`. Send it a POST request:

```bash
curl -X POST "https://zoom.us/oauth/token" \
  -H "Authorization: Basic $(printf '%s:%s' "$ZOOM_CLIENT_ID" "$ZOOM_CLIENT_SECRET" | base64)" \
  -H "Content-Type: application/x-www-form-urlencoded" \
  -d "grant_type=account_credentials&account_id=$ZOOM_ACCOUNT_ID"
```

The `Authorization: Basic` header carries the client ID and client secret, joined by a colon and base64-encoded. The form-encoded body sets `grant_type` to `account_credentials` and passes the account ID as `account_id`.

**Step 3: Inspect the response.** Confirm two things: the response is JSON, and it contains `access_token`.

**Step 4: Plan the refresh.** Record when the token expires and refresh it proactively. The runbook's instruction is to refresh before expiry.

**Step 5: Investigate intermittent failures.** Authentication that works on some attempts and fails on others has two suspects in the runbook. One is clock skew, meaning a system clock that has drifted from the correct time. The other is a stale cached token that the service is still presenting.